**Does the model always have to decide when an Agent Skill gets used, or can my users trigger one themselves?**

Users should be able to trigger one themselves. An agent or development tool that supports Agent Skills should offer user-explicit activation, meaning a person picks a skill directly and doesn't wait for the model to judge that it's relevant. The most common design is a slash command or a mention that your harness (the application code around the model) intercepts before the message goes on:

```
/skill-name
$skill-name
```

Neither form is mandatory. The syntax is your choice as the implementer, so use whichever suits your interface, as long as the harness recognizes it and activates the named skill.